The tres-cost-basis skill in the TRES Finance plugin for Claude Code pages through the `assetBalance` query, which supplies cost basis results per asset-wallet pair. The first call uses these variables:

```json
{"limit": 50, "offset": 0}
```

If the returned `totalCount` exceeds 50, the skill has Claude increment `offset` by 50 and fetch again, repeating until all results have been retrieved.